Revenue, EPS and gross margin each appear on the first page of an earnings update as actual versus consensus, with the beat or miss beside them: `+X.X%` for revenue, `+$X.XX` for EPS, and `+XXbps` (basis points) for gross margin. Above that results snapshot table are the key takeaways, the rating, and both the new price target and the earlier one. This is page 1 of the template in the equity-research earnings command of Anthropic's anthropics/financial-services repository.